**Finding omitted MCP tools and a model's input limit**

Tools from an MCP server are left out of Claude Code when the API would reject their input schema. Since version 2.1.323, the count of such tools and the reason appear in `/mcp`. That release also helps clients of the Claude apps gateway: where a model's context window is certain on every upstream, its `max_input_tokens` is stated by `/v1/models`.